**One message, followed through the logs: an Access Transparency timeline**

This illustrative sequence follows a single Claude Messages API request at an organization that has both Access Transparency (a record of human access to its content by Anthropic personnel) and customer-managed encryption keys (CMEK).

**The request.** The response body carries an `id` such as `msg_0ExampleExampleExample`. The application stores that value with the name of the app and the conversation. If it skipped this step, a later event could not be matched to the request.

**Key use.** Anthropic's use of the organization's key appears in the cloud KMS audit log, which is CloudTrail, Cloud Audit Logs, or Azure Monitor. These entries independently confirm how the key is being used, but they do not list human reads one by one.

**A reviewer opens the message.** The KMS log might show no new decryption entry at this moment, because keys are cached for short periods. The per-access record is the `anthropic_access` event, which only a human view can trigger.

**The event lands.** It reaches the Compliance API Activity Feed within 2 business days of the view, not instantly. The team's SIEM alert catches it because the alert looks back over a window of that length.

**The match.** The event's `resource_details.id` is `msg_0ExampleExampleExample`, the value stored at the start, so a join against the application's logs names the conversation.

**A possible branch.** In the rare case that the content is preserved beyond standard retention, a `cmek_preserve` event is written too. That type follows the preservation itself, whether a reviewer or an automated safety pipeline started it, and it is the only event that automation can initiate.